**Decision Guide: The Questions Behind GitLab's Model Choices**

GitLab, the DevSecOps platform, runs a multi-model approach to AI, matching models to tasks. Anthropic's customer story on GitLab shows several questions that shaped its use of Claude.

**1. Who judges the candidates?** GitLab created a model evaluation team. It assesses new vendors and new versions of models so that the company uses the best tool for each task.

**2. Which model fits which use case?** Taylor McCaslin, GitLab's Group Manager of Product, Data Science AI/ML, explained that the company has AI-powered use cases across the entire software development lifecycle and therefore needs "an approach that enables us to choose the right model for the right use case." For that reason McCaslin called the Claude model family approach "a huge advantage for our team."

**3. How well do the models handle development work?** McCaslin reported that Claude 3 models performed consistently strongly on "thoughtful, holistic, and contextualized code generation" and on other tasks related to software development. McCaslin attributed this partly to Claude's long context window.

**4. Does the vendor fit the company's stance on privacy?** GitLab's value proposition has security and speed at its core, and the company needed to balance what AI could offer with a privacy-first way of embedding it across the platform. In McCaslin's assessment, Anthropic shares GitLab's values of privacy and transparency and is straightforward to work with, which McCaslin considered especially important for an enterprise organization that builds reliable software.